Check, run, reply: a TypeScript client handles a custom tool request this way while dynamic workflow runs progress in Claude Managed Agents (beta). The check skips anything whose permission did not evaluate to `"allow"`, leaving that call unexecuted and unanswered here. The run step is your own `callTool`, which returns text. The reply is a `user.custom_tool_result` answering the `agent.custom_tool_use` event:

```typescript
case "agent.custom_tool_use": {
  if (event.evaluated_permission !== "allow") break;
  const result = await callTool(event.name, event.input);
  await client.beta.sessions.events.send(session.id, {
    events: [{
      type: "user.custom_tool_result",
      custom_tool_use_id: event.id,
      content: [{ type: "text", text: result }],
    }],
  });
  break;
}
```

In working code, also catch a 400 on that send, log it and go on.